**Q: Automatic deletion leaves a chat's artifact alone while it's still in use. Does the Storage window behave the same way?**

Not in recent versions. In Claude Desktop on third-party (3P), version 20.10192.0 or later, the **Storage** window, where users free up disk space, deletes a chat's artifacts even if they're still in use. Automatic deletion of idle sessions doesn't do that.

A separate rule covers artifacts that were changed from more than one place. In Claude Desktop 20.3155.0 or later, an artifact that another chat, a task, or a Code session has also changed stays, as it does when you delete the chat yourself. The window deletes inactive chats, except pinned ones, and you can't undo its deletions.